**Surely the Claude API traces every call it receives, file uploads included?**

It doesn't. With OpenTelemetry API tracing alone, you get Messages API, Message Batches API, and Sessions API requests, but other requests that the Anthropic SDK makes, such as uploading files, are not captured. Those appear only when SDK tracing is on, whether by itself or combined with API tracing.

So if your app uploads a file through the Anthropic SDK and then sends a Messages API request, API tracing records the second step and misses the first. To see the upload, set up SDK tracing in code by registering a tracer provider. That step needs no permission, and it covers clients that use the Anthropic SDK.